Deletion by the developer is what removes a Claude Managed Agents session transcript; until then it persists, because a session is a stateful resource. Memory stores (beta), which hold text documents that agents carry from one session to another, come with a related retention status. Apart from self-hosted Managed Agents under Legacy ZDR, which is the single exception, they are not eligible for zero data retention (ZDR).